A newly hired support rep at Impel has a difficult dealer call coming and wants to rehearse out loud, then learn what to fix. Impel, which builds AI for automotive dealers and OEMs, has a dealer roleplay agent built with Claude for this, described in Anthropic's case study. The agent runs custom tracks from sales through support. It speaks via speech-to-text and text-to-speech, so the rep talks and hears replies. It opens in character, for example: "I've got about 30 minutes before I need to jump into a floor meeting, so let's make this count. I'm Derek". Each session is scored on four things: objection handling, rapport, product knowledge and next steps. The agent sends the scorecard to the rep by direct message in Slack.